Years of saving ideas have left an interior decorator's Pinterest account in disorder. Some collections carry outdated names, kitchen photos sit among bathroom photos, and several captions contain typos. She wants help cleaning up, though she fears losing something through an unwanted deletion.

In the MakeBox for Pinterest plugin for Claude, manage-boards reviews and organizes the user's Pinterest boards, sections and existing Pins. Its operations are list, create, rename, edit Pin text, move and delete. The plugin's listing says that changes are always made with the user's approval, which speaks to the decorator's worry about deletion. She can begin with a list of her boards, then rename the outdated ones, move the kitchen Pins to the right place, and correct the typos by editing Pin text. Each of those changes requires her approval.